The `ant` command, known as the Anthropic CLI, mirrors the Claude Platform API: every API resource is exposed as a subcommand. One of its commands serves teams that manage resources through version control:

```
ant apply
```

Using `ant apply` is the recommended way to keep Claude Platform resources, such as agents and environments, as version-controlled files.